About $1.8 trillion is the valuation that Anthropic gives for the largest sovereign wealth fund in the world, on the page introducing its webinar with that fund's manager and AWS. The organization that manages the fund is Norges Bank Investment Management (NBIM). Two NBIM staff are listed as speakers in the webinar: Stian Kirkeberg, Head of ML and AI, and Regina Jarstein, Head of Service Provider Management.